# Design note: preparing a sandbox for memory and tracing

This note covers a Claude Managed Agents self-hosted deployment in which a spawn script starts a sandbox for each claimed work item, and an SDK `EnvironmentWorker` (Python, TypeScript or Go) runs inside it.

**Secret forwarding.** The spawn script passes `ANTHROPIC_WORK_SECRET` into the sandbox. Sessions with memory stores need this per-session `secret`; without it the work item fails and the log reads `the work item carried no sessions token`, which Go exposes as `ErrSessionMemoryNoToken`. A forgetful script is one cause. The other is that memory on self-hosted isn't enabled for the organization. If a worker that polls and runs in a single process still logs the line, the matter goes to support.

**Memory directories.** The image provides a writable `/mnt/memory`, where the worker places each store. A killed worker can leave a directory behind, which later triggers `something already exists at the memory store's path`. The runbook says to remove the directory named in the log and accept that its unsynced edits are gone. Stopping early through a signal handled as cancellation lets the upload run before exit.

**Tracing.** OpenTelemetry tool spans must come from the sandbox, since the Claude API emits none for tools executed there. The worker produces them in its own process, with one `anthropic.environment.work` span per work item above them. The design therefore has two requirements. The entrypoint registers a tracer provider in the worker's process, and the VPC or firewall rules, which the team controls in a self-hosted environment, let the sandbox reach the tracing backend.